**If my session idles with `retries_exhausted`, can I just keep the stream open and wait for it to recover?**

No, treat it as final. On a Claude Managed Agents `session.status_idle` event, a `stop_reason.type` of `retries_exhausted` marks a terminal failure. Leave the stream loop, then call `sessions.retrieve()` to look at the session's error state. With the TypeScript SDK's beta sessions API, where `stream` is the session's open event stream:

```ts
for await (const event of stream) {
  if (
    event.type === 'session.status_idle' &&
    event.stop_reason.type === 'retries_exhausted'
  ) break
}
const s = await client.beta.sessions.retrieve(session.id)
```

This snippet shows only the failure case. A complete loop also breaks on `session.status_terminated` and on any other idle reason except `requires_action`.